`claude_artifact_type_pin_updated` (object `ClaudeArtifactTypePinUpdated`) appears in Anthropic's Compliance API feed, `GET /v1/compliance/activities`, when a Claude artifact is pinned or unpinned for an artifact type. An example is a design system pinned so that every member sees it in their picker. `action` is `"pinned"`, `"unpinned"` or `"unspecified"`, and `type_claude_artifact_id` is the tagged ID of the published artifact that defines the template the pin belongs to. Neither artifact named is modified, and pinning does not change who can open it.